The claude-md-improver skill, part of the CLAUDE.md Management plugin in anthropics/claude-plugins-official, lists six common issues to flag in CLAUDE.md files. Stale commands are build commands that no longer work. Missing dependencies are required tools that go unmentioned. Outdated architecture means a file structure that has changed. Missing environment setup covers required env vars or config. Broken test commands are test scripts that have changed, and undocumented gotchas are non-obvious patterns not captured.